# Planning downtime for a Claude Managed Agents webhook receiver

Suppose the server that receives your Claude Managed Agents webhooks (beta, Claude API and Claude Platform on AWS) must go down for a 30-minute upgrade. What happens to the endpoint and its events depends on what callers get back during that time.

**Option A: the server returns errors such as 503.** Only a `2xx` status, for example 200 or 204, acknowledges a delivery, and every other response counts against the endpoint. These failures are retried. Each event gets up to three attempts in total for this endpoint, separated by jittered exponential backoff between 5 and 120 seconds, always with the same `event.id`. That schedule is far shorter than 30 minutes, so events from most of the window use up their attempts and are dropped.

**Option B: the server redirects to a maintenance page.** This is the worse choice. Redirects are never followed, and a `3xx` disables the endpoint on the very first attempt with the reason `auto-disabled: endpoint URL returned a redirect (3xx)`. A response that triggers auto-disable is not retried, and the endpoint stays off until you re-enable it in Console.

**Can Option A disable the endpoint too?** It can, if the failure lasts long enough. The reason `auto-disabled after sustained delivery failures` is triggered by how long the endpoint has failed without interruption. The number of failed deliveries is not the trigger, and one `2xx` resets the window.

**Plan.** Exclude the webhook path from any redirect rule and keep the outage short. Once the server is back, confirm in Console that the endpoint is not `disabled`, and then list or fetch the affected resources through the API to catch up.